**Q: `claude ultrareview` exits in CI with `Error: Workspace not trusted`. Fix?**

Set `CLAUDE_CODE_DISABLE_ULTRAREVIEW_TRUST_CHECK` to `1` (Claude Code v2.1.309 or later). It keeps `claude ultrareview` from exiting with that error when it runs without a terminal or with `CI=true`. The command still asks about trust when it can.

```bash
export CLAUDE_CODE_DISABLE_ULTRAREVIEW_TRUST_CHECK=1
claude ultrareview
```

From v2.1.314, the variable reaches further and also skips the trust check in `/ultrareview` and `/code-review ultra`. Set it in the launch environment, not in a settings `env` block, and use it only where every review starts in a folder you trust.